**Q: I keep hearing about running a "team" of Claudes in Claude Code. What does that actually look like, and who's in charge?**

The feature is called agent teams, and it is experimental and off by default. An agent team is several Claude Code instances working together. One session takes the role of team lead: it coordinates the work, hands out tasks, and pulls the results together. The other instances are teammates. Each teammate works independently inside its own context window, and teammates communicate with one another directly. You aren't limited to speaking with the lead either. You can address any teammate yourself, with no need to route the message through the lead.